# Design note: a spend tally for a batch of prompts in the Python Claude Agent SDK

**Context.** A script sends several unrelated prompts, one `query()` call after another, without the `resume` or `continue` option. Such calls are independent: the results of each describe that call only. The script must build the combined cost itself from the last `total_cost_usd` of every call.

```python
from claude_agent_sdk import query, ResultMessage
import asyncio


async def main():
    total_spend = 0.0
    prompts = [
        "Read the files in src/ and summarize the architecture",
        "List all exported functions in src/auth.ts",
    ]

    for prompt in prompts:
        call_cost = 0.0
        try:
            async for message in query(prompt=prompt):
                if isinstance(message, ResultMessage) and message.total_cost_usd:
                    call_cost = message.total_cost_usd
        except Exception as error:
            print(f"Call failed: {error}")
        total_spend += call_cost

    print(f"Total spend: ${total_spend:.4f}")


asyncio.run(main())
```

**Choice 1: assign inside the loop.** A call may yield more than one `ResultMessage`, each with the call's running total, so `call_cost` is overwritten and ends up holding the last one.

**Choice 2: test the field for truthiness.** The check passes over a zeroed result left by a crash. It also passes over `None`, which matters because Python types the field as optional.

**Choice 3: add after the `try`/`except`.** A single-shot `query()` raises after yielding an error result (the TypeScript SDK throws in the same situation). The cost from that result is already in `call_cost` when the exception arrives, so the failed call still counts and the batch moves on to the next prompt.

**Limits.** Connection and process failures yield no result message, so they supply no cost to record. The final `total_spend` is a client-side estimate and must not drive end-user billing.